Captain Reyes practices military justice, and the menu of commercial, privacy, product, employment, litigation and M&A describes none of her work. The Legal Builder Hub plugin's cold-start-interview skill anticipates practices like hers, listing international arbitration, public international law, amicus-only, academic consulting, pro bono panel, tribal court, military justice and maritime as examples.

The skill tells Claude to ask for a description in the user's own words: what she does, who for, what jurisdictions and forums, and what the work looks like. Questions that don't apply are skipped or adapted. Claude is then to build the practice profile from that free-form description, flagging which template fields were filled, adapted, or left empty because they don't apply. The skill gives its reason directly: "A profile built from a forced fit is worse than a sparse profile built from what's actually true."